# Vendor questionnaire: can your endpoint receive Claude API traces?

Send these questions to an observability vendor before you register its OTLP/HTTP endpoint as a *destination*, the place where the Claude API delivers OpenTelemetry spans.

**1. How quickly does your ingest endpoint respond?**
Per request, the API allows 5 seconds for the TLS handshake and 5 seconds for response headers. A delivery gets 10 seconds overall, resends included.

**2. Do you accept gzip request bodies?**
Deliveries arrive compressed, with `Content-Encoding: gzip`. A vendor that can't read them should answer `400`, `406`, `415` or `422`. The API then sends the same spans again right away without compression, and usually sends later requests to that destination uncompressed for about a day.

**3. What does a client see during your outages?**
The API retries later, a limited number of times, after a timeout, a connection, TLS or DNS failure, an invalid address, or a `408`, `429` or `5xx` response. Any other failure isn't retried.

**4. Can we authenticate with a request header?**
For spans from Claude Platform on AWS, use a header, not an IP allowlist. The IP addresses that deliveries come from can change.

**5. How large are your URL and credentials?**
They have to fit these destination limits:

| Setting | Limit |
| --- | --- |
| Endpoint URL | 2,048 characters |
| Request headers | 20 |
| One header name | 128 bytes |
| One header value | 4,096 bytes |
| All names and values together | 16,384 bytes |

A vendor token of 5,000 bytes is too long for one header value, even though it is well under the combined limit.